**A shorter prompt that costs more**

An agent on the Claude API can start each task with fewer input tokens and still finish at a higher cost. This happens when context was removed from the prefix and the tokens used to locate it later exceed what including it upfront would have taken. Whether that occurs depends on the path the agent follows through a task, so the prefix count alone does not settle it; run your own eval and compare cost per task. The caution applies to every form of progressive disclosure, the practice of deferring context until it matters.